"Eighteen percent failing" is the only figure on the status board for an aquarium care chatbot built on the Claude API. The developer plans to spend a week rewriting its water-chemistry instructions, assuming every zero means a wrong answer about pH or tank mates.

A single rate hides why cases scored zero. When the causes are mixed, the final report of `/claude-api hillclimb`, the workflow for improving an app against a fixed eval, includes a failure taxonomy. It counts how many failures were refusals, how many were harness or serving errors, and how many were timeouts, set against genuine capability misses. With that breakdown, the developer can see how much of the eighteen percent is the chatbot answering badly and how much comes from requests that were declined, errored or never finished.